A bare `grade`, meaning a single bool or number on a `results.jsonl` row, stops working once several metrics are declared for an eval in the `/claude-api build-eval` layout. The report adapter looks for per-case scores in `grade` and in no other field, so the bare value renders as dashes in every metric column. With multiple metrics, `grade` must be a `{metric_id: number}` dict, for example `{"precision": 1.0, "recall": 1.0, "specificity": 0.0}`.